Sofia runs a monthly learning session for her company's engineering team. The group has finished the Python notebooks on building agents with the Claude Agent SDK, and she has started collecting scattered links for next month, assuming there are no more recipes where those came from.

The notebooks her team completed are the Agent SDK series, which is only one part of the Claude Cookbook. The full Claude Cookbook holds recipes across Claude products. To plan sessions that reach past agent building, Sofia can browse the complete Claude Cookbook. The Agent SDK series remains the place for a teammate who wants the ordered path from a simple research agent to multi-agent systems.